Where does the work happen when Claude handles a GitHub pull request or issue through an action? Execution takes place entirely on the GitHub runner that belongs to the user, while Anthropic API calls are sent to the provider the user picked. The README of Claude Code Action lists this under the feature "Runs on Your Infrastructure".